The `output_format` parameter, used for structured outputs (responses guaranteed to conform to a schema), got a new place in Claude API requests on January 29, 2026:

```
output_format         (beta location)
output_config.format  (new location)
```

The move came as structured outputs left beta on the Claude API and stopped requiring a beta header. Existing beta users were allowed to keep sending the header during the transition period. On Amazon Bedrock and Microsoft Foundry, the feature remained in beta.